**Q: Let me check my understanding of the Slack × Claude Managed Agents quickstart. The bridge learns that the agent has finished from a webhook event, and only then posts to Slack. Is that right?**

That is right. In this quickstart from anthropics/claude-quickstarts, Claude runs on Anthropic infrastructure until the Managed Agents session goes idle. At that point a `session.status_idled` event arrives at the bridge's `/managed-agents/webhook` route. The handler calls `sessions.retrieve` to fetch the session and reads its metadata, which holds `slack_channel` and `slack_thread_ts`. With those values it posts the reply through Slack's `chat.postMessage` method, so the answer lands in-thread for the person who mentioned the agent.